**`aws bedrock create-project` for an EFS end customer**

`aws bedrock create-project` is the AWS CLI command that an Enterprise Frontier Safeguards (EFS) platform runs to create an Amazon Bedrock project for one end customer alone. A platform is a company serving Claude to its own customers. The command sets `--data-retention mode=aws_review`:

```bash
aws bedrock create-project \
  --name example-co \
  --data-retention mode=aws_review \
  --region us-east-1
```

Keep the project's ID and ARN from the response. Neither the project nor the customer's user profile may ever be reused for another end customer.